**PostCompact hook input**

PostCompact hooks in Claude Code, which run after a compact operation completes, receive two fields on top of the common input fields: `trigger` and `compact_summary`. The `compact_summary` value is the conversation summary that the compact operation generated. An input for a manual compaction looks like this:

```json
{
  "session_id": "abc123",
  "transcript_path": "/Users/.../.claude/projects/.../00893aaf-19fa-41d2-8238-13269b9b3ca0.jsonl",
  "cwd": "/Users/...",
  "hook_event_name": "PostCompact",
  "trigger": "manual",
  "compact_summary": "Summary of the compacted conversation..."
}
```